An MCP tunnel integration that already sends `anthropic-beta: mcp-tunnels-2026-05-19` and uses the `org:manage_tunnels` scope does not stop working the moment its endpoint is marked deprecated. It keeps running through a migration window, and no longer than that. The endpoint in question is Get Tunnel in Anthropic's Admin API, `GET /v1/organizations/tunnels/{tunnel_id}`, due for removal when the window is over and succeeded by the Claude API's `/v1/tunnels`.